**How to Build the Maintenance Export for Claude for Manufacturing**

These steps are for an IT team scheduling the maintenance export specified by the `onboarding` skill of Anthropic's Claude for Manufacturing plugin. The specification applies when the plant's maintenance system (CMMS) has no live connector.

1. **Include the required columns.** `work_order_id` is the CMMS's own ID, unchanged. `asset_id` matches the ID in the downtime export from the MES (manufacturing execution system); supply both columns if the systems differ. `asset_name` is the plant's name for the machine. `type` is `corrective`, `preventive` or `inspection`, mapped from the CMMS's own types and never blank. `status` is `open`, `in_progress` or `closed`. `opened_at` completes the set.
2. **Add optional columns where available:** `failure_mode`, `close_out_note`, `parts_used` (as `part_no:qty;…`), `labor_hours` in decimal hours, and `pm_plan_id`.
3. **Write timestamps in ISO 8601 with an offset,** such as `2026-09-08T06:12:00-04:00`. Fill `closed_at` once the work order is closed, and leave it blank, never zero, until then.
4. **Save the file as CSV:** UTF-8, comma-delimited, header row, quoted text fields.
5. **Schedule delivery** to the export folder beside the MES files, nightly by 02:00 local time or on the MES files' cadence.
6. **Cover a rolling 90 days of `opened_at`.** Re-export late or corrected records in full inside that window; the newest file wins on `work_order_id`.
7. **Add an asset register** as a second file, for which weekly is enough. Its columns are `asset_id`, `asset_name`, `work_center`, `cell`, `make`, `model` and `install_date`.

The two files use these names, with the maintenance file dated the day of export:

```
cmms_maintenance_<YYYY-MM-DD>.csv
cmms_assets_<YYYY-MM-DD>.csv
```